**Q: I just wrote my first MCP server in JavaScript. Should I hook it up to Claude Code right away and see if it works?**

Check it on its own first. An MCP server is a program that gives Claude tools it can call, and you can exercise it without Claude. Start the server in one terminal, then use `curl` in a second terminal to send the requests Claude would send: `tools/list` to see which tools it offers, and `tools/call` to run one. For a Streamable HTTP server at `http://localhost:3000/mcp`, the first check looks like this:

```bash
curl -sS -X POST http://localhost:3000/mcp \
  -H 'Content-Type: application/json' \
  -H 'Accept: application/json, text/event-stream' \
  -d '{"jsonrpc":"2.0","id":2,"method":"tools/list","params":{}}'
```

Once both requests return what you expect, you know the server works by itself and can register it with Claude Code.